**When does a Claude Tag request go out with no credential on it?**

Agent Proxy, the network boundary outside Claude Tag's sandbox, forwards a request without a credential in two situations.

1. The destination is an allowed domain that applies to the Slack channel, the request uses an HTTP method and path that the domain entry allows, and the domain either matches no credential or takes priority over one.
2. The host is allowed by the network access setting of the environment that the scope's sessions run on, and no domain entry limits that host.

By contrast, a destination that matches a credential's allowed websites, with no allowed domain taking priority, is forwarded with that credential attached. A destination that nothing allows is blocked.